**Practice set: identify the Anthropic address**

Anthropic uses fixed outbound IP addresses to connect to your systems and fixed inbound addresses that you connect to for the Claude API, Claude Console and claude.ai. Try each exercise before reading its answer.

**1. A log shows a connection from `153.61.219.40` to your Git host. Is it in a range listed for that traffic?**
Yes. It lies in `153.61.216.0/21`, one of two ranges listed for Git hosts, connectors, webhooks and inference hooks. The other is `160.79.104.0/21`, and an allowlist needs both.

**2. `153.61.210.7` fetches a file from your server. Which listed traffic type fits?**
File downloads, which come from `153.61.208.0/21` or `160.79.104.0/21`. Their second range differs from the `153.61.216.0/21` that webhooks use. Anthropic's list of traffic types isn't complete, so the match is suggestive only.

**3. Should `2607:6bc0::/48` go on the list of sources allowed to call your MCP server?**
It isn't listed for that. It is Anthropic's one listed IPv6 range and it is inbound, a destination for your network. It also doesn't apply to API requests on Claude Platform on AWS or Claude Models on Google Cloud (Anthropic managed). The listed outbound ranges are IPv4: `160.79.104.0/21` and `153.61.208.0/20`.

**4. An old rule allows `34.162.142.92/32`. Keep it?**
Remove it. Anthropic phased it out, along with `34.162.46.92/32`, `34.162.102.82/32`, `34.162.136.91/32` and `34.162.183.95/32`.

**5. Where would you check whether a website visit came from an address of Claude's hosted browser?**
Look at the `Claude-Agent` entry at claude.com/.well-known/sail. Check the current version, since those addresses can change over time.